"We'll study liver scarring with imaging, and it will be important," wrote a new lab head in her draft, and a colleague told her both halves were too vague. Two items in the Problem Ideation Document, the deliverable of the Intuition Pumps skill in Anthropic's bio-research plugin, demand more precision. "The Approach" must specify whether the project is perturbation, measurement or computation, and whether it is logic or technology. For measurement, logic means a novel application of existing tools, while technology means a new measurement capability. The skill's own examples classify using tissue clearing to study liver fibrosis as measurement logic and developing tissue-clearing techniques as measurement technology. "Why It Matters" states potential impact either as generality × learning or as technology development.